Scheduled Cowork tasks in third-party (3P) deployments got a higher turn limit in Claude Desktop v6.28899.2 (2026-11-19): they stopped at 10,000 turns instead of 100, so that long tasks could finish. The drawback was that a task stuck in a loop could use far more tokens on the organization's provider. `inferenceMaxTokensPerWindow` with `inferenceTokenWindowHours` stops such a task, though cached tokens don't count toward that limit.